Mode 2 of the amendment-history skill, in Anthropic's claude-for-legal commercial-legal plugin, is the provision trace, which follows one clause through a contract's amendments. Claude is told to show only what changed and to skip entirely any amendment that left the provision untouched. The output quotes the original language exactly, with a one-sentence plain-English gloss. Each relevant amendment gets exact "Was" and "Now" quotes and one sentence on the practical effect on the parties. "Current controlling language" then states the text with its section, the document it comes from, and the date.